One bad server doesn't ruin an import of MCP servers from Claude Desktop into Claude Code. The remaining selected servers are still added, and every failure gets its own line in the form "Could not import <name>: <reason>", so you can see which servers need attention and why. This behavior of `claude mcp add-from-claude-desktop` dates from v2.1.205; in earlier versions, the first failing server halted the import.